# Code review: a first Claude API call with the Anthropic SDK for Go

A teammate submitted this fragment. The deployment environment already defines `ANTHROPIC_API_KEY`.

```go
client := anthropic.NewClient(
	option.WithAPIKey("my-anthropic-api-key"),
)
message, _ := client.Messages.New(context.TODO(), anthropic.MessageNewParams{
	MaxTokens: 1024,
	Messages: []anthropic.MessageParam{
		anthropic.NewUserMessage(anthropic.NewTextBlock("What is a quaternion?")),
	},
	Model: anthropic.ModelClaudeOpus5_6,
})
fmt.Printf("%+v\n", message.Content)
```

**Comment 1: client construction is correct.** `anthropic.NewClient` is how a client gets created, and it accepts options such as `option.WithAPIKey`. Remember that `option` is a separate package, so using it means importing `github.com/anthropics/anthropic-sdk-go/v2/option` in addition to the main package.

**Comment 2: the explicit key is unnecessary here.** By default the SDK takes the API key from the `ANTHROPIC_API_KEY` environment variable, looking it up through `os.LookupEnv("ANTHROPIC_API_KEY")`. Since the environment provides it, the option can go. Keep `option.WithAPIKey` for cases where the key has to be passed explicitly.

**Comment 3: the model selection can stay.** Assigning `anthropic.ModelClaudeOpus5_6` to the `Model` field of `anthropic.MessageNewParams` picks the model with a constant that the `anthropic` package defines.

**Comment 4: the error is thrown away, which blocks approval.** `client.Messages.New` hands back both a message and an error, and the `_` discards the second value. Capture it, compare it with `nil`, and read `message.Content` only afterward.

Revised version:

```go
client := anthropic.NewClient()
message, err := client.Messages.New(context.TODO(), anthropic.MessageNewParams{
	MaxTokens: 1024,
	Messages: []anthropic.MessageParam{
		anthropic.NewUserMessage(anthropic.NewTextBlock("What is a quaternion?")),
	},
	Model: anthropic.ModelClaudeOpus5_6,
})
if err != nil {
	panic(err.Error())
}
fmt.Printf("%+v\n", message.Content)
```